Every agent at a travel-insurance comparison site is deployed from a file in the repository with `ant apply`. A colleague has pasted a JSON snippet into chat that lets the policy-reading agent split a large batch across many parallel agents, and the maintainer can't tell where it belongs in that file.

The snippet is the `multiagent` block of Claude Managed Agents (beta), which switches on dynamic workflows: runs in which the agent writes a workflow and hands pieces of a job to other agents. In an `ant apply` agent file, this block goes in the YAML frontmatter. Its keys and values match the API request, so `{"type": "multiagent_20261001", "workflows": {"type": "enabled"}}` becomes:

```yaml
multiagent:
  type: multiagent_20261001
  workflows:
    type: enabled
```

Workflows default to enabled on this type, but writing the setting out is still recommended.